**Our nightly provisioning job will run under a service account that only has a role in one workspace. Is that enough to create Claude API user profiles?**

Yes, if that role is developer or admin. A user profile is the `uprof_` record you create for each end customer so Anthropic can tell their traffic apart. A service account's credential can create and manage these profiles with the developer or admin role in either the organization or the workspace.

The rule differs for a credential that belongs to a person. That person needs the developer, admin, owner, or primary owner role in the organization. In both cases, use an access token with the `workspace:developer` scope for the organization that serves your end customers. An Admin API key isn't required.